Shortening a Claude Messages API conversation can break async tool calls. Trimming old turns, or discarding the messages ahead of a `compaction` block, may remove the `tool_use` block that a late result (one following the call's first result) refers to. A saved copy lets you restore those messages, which must cover both the call and its results. Lacking one, remove all of that call's results from the request. The symptom is the 400 error "unexpected `tool_use_id` found in `tool_result` blocks".